On her first morning with Claude Desktop for Claude for Government, a budget analyst opens the app on her Windows PC and finds a card titled **Additional setup needed**. She clicks **Enable**, Windows asks for permission she doesn't have, and she files a help desk ticket.

The card appears because her device lacks the **Virtual Machine Platform** optional Windows feature. It is shown to users who have Cowork (the agentic workspace in Claude Desktop) or Advanced file analysis in Chat. The **Enable** button asks Windows to run PowerShell as an administrator, and a standard user such as the analyst cannot approve that request.

An administrator fixes it by turning the feature on from an elevated PowerShell session and then restarting the PC:

```powershell
Enable-WindowsOptionalFeature -Online -FeatureName VirtualMachinePlatform -All -NoRestart
```